The `stop_reason` value `tool_use` on a Messages API response means that Claude wants to call tools. When the Python client from the 2026-07-28 Model Context Protocol (MCP) client tutorial sees it, the client runs the requested tools on the MCP server and sends the conversation to Claude again. The loop is bounded: it continues for at most `MAX_TOOL_TURNS` rounds, a constant set to 10. If tools are still being requested after that, the client stops and adds a notice to its output.

```python
MAX_TOOL_TURNS = 10
```

```python
if turn == MAX_TOOL_TURNS:
    final_text.append(f"[Stopped after {MAX_TOOL_TURNS} tool-use turns]")
    break
```